Automatic citation of retrieved sources was the goal of a Claude API beta that opened on July 3, 2025. Consider a retrieval-augmented generation (RAG) application whose tool searches a collection of repair manuals. From that date the tool could send back results carrying proper source attribution, and Claude cited those sources in its answer automatically. While the beta lasted, requests needed the beta header `search-results-2025-06-09` to enable this. Anthropic called the feature search result content blocks.